**An owner archived a bunch of things in our project tag setup. Which errors should I expect from the Claude Admin API now?**

Three `400` codes in `error.details.error_code` can trace back to archiving in project tags (beta), depending on what was archived:

| `error_code` | What is archived | Next step |
| --- | --- | --- |
| `tag_key_archived` | The tag key itself | Look at the key, not the value |
| `tag_value_archived` | A value on the list kept by a key that takes any value | Use another value |
| `tag_value_not_on_list` | Possibly a value on a key that takes only listed values | Have an owner restore it |

The last code is ambiguous. It means that the value isn't active on the list, which also covers a value that was never added. In that case, add the value.